A developer who sends a prompt to the Claude API waits while the model processes that input and writes its output. The length of that wait depends on things such as how large the model is, how complex the prompt is, and what infrastructure sits beneath the model and the point of interaction. This processing and generation time is called latency.